**Identity and credentials in Claude Commerce Agents backends**

Anthropic's GitHub repository anthropics/commerce-agents defines two agents built on Claude: a shopping agent for customers and a merchant agent for back-office staff. The agents read a business's data through `StorefrontBackend` and `MerchantBackend`, which translate the business's systems into records. The contract for both is the set of method docstrings in each role's `backend.py` and `types.py`.

A principal is the party on whose behalf a session acts. The host, meaning the application that runs the agent, authenticates the caller and opens a session with the principal it resolved. For the shopping agent that is a customer id; for the merchant agent it is a merchant id together with an operator. Each backend method is handed the session object and takes the identity from it, so a user id appears in no route and no tool argument.

Credentials follow identity and are kept from the model. A per-customer token sits on a subclass of the session context, or in a store that the host fills at sign-in and the backend looks up by customer id. A service credential is given to the backend's constructor.

Guests count as principals too. The session is marked as a guest, and a read that requires an account, such as order history or saved addresses, raises an exception that an executor subclass converts into "ask the customer to sign in". Signing in begins a new session.

On Managed Agents, the platform keeps one credential per MCP server in a vault, and the business's MCP server works out the customer from the authenticated request. A per-customer identity travels as one vault credential per customer session, or as a signed claim that the business's gateway checks on every request.